Just-in-time credential grants are a security feature that Anthropic said it planned to add to Claude Tag, the product in which Claude works in shared Slack channels under its own admin-provisioned accounts. As Anthropic described the plan in its article on agent identity, such a grant would let a user approve a single sensitive action in the moment without permanently widening the agent's scope. The article presented the grants as future work.